**When the MCP Inspector CLI rejects a command line**

An unknown flag, two flags that conflict, a missing flag, invalid JSON, an unsupported URL scheme, or a `--tool-arg` that is malformed or of the wrong type all make the MCP Inspector CLI refuse to run. These mistakes end with exit code `1` and the name `usage` in the stderr error envelope. Not every `1` is a typo, though: an unexpected breakage shares the number under the name `error`, and refusals that have their own name report it, as with `events_unsupported` or with `store_unavailable` when the secret store can't be read.